Averaging every successful attempt in one big pool seemed natural to the developer of a car-rental FAQ assistant, until his summary page showed 0.50 where the main report showed 0.33.

A custom results page in the Claude API hillclimb workflow takes means the way the report builder does, so that it agrees with `report.html`. It first averages each case over its status-ok reps, the repetitions that finished with an ok status. It then averages those values over cases.

Suppose case A has three ok reps scoring 1, 1 and 0, and case B has one ok rep scoring 0 plus two errored attempts. Pooling gives 2/4, or 0.50. The builder's way gives A 0.67 and B 0, for a mean of 0.33. The two errored attempts are counted beside the mean, never in it, and truncated attempts are treated likewise.